**`recommended_model` and the fallback credit fields in a Claude API refusal**

`recommended_model` is a field of `stop_details`, the object attached to a Claude API refusal, and is defined on the beta Messages endpoint (`beta/messages`). It is present only when the request set `fallbacks`. The value is a hint, and the request might not be valid for the model it names. Two more fields are conditional as well: `fallback_credit_token` and `fallback_has_prefill_claim` are present in `stop_details` when the request uses one of the fallback credit betas.